**Reviewing a teammate's Ruby PR for Claude Managed Agents. The toolset hash has both `default_config` and `configs`. Aren't those the same thing twice?**

They do different jobs. In the `agent_toolset_20260401` toolset, `default_config` is where this agent sets its permission policy, for instance `{permission_policy: {type: "auto"}}`. The `configs` array holds one entry per tool that you want to configure individually, each identified by `name`, with a setting such as `enabled: false`.

```ruby
{
  type: "agent_toolset_20260401",
  default_config: {permission_policy: {type: "auto"}},
  configs: [
    {name: "web_fetch", enabled: false},
    {name: "web_search", enabled: false}
  ]
}
```

That hash selects the `auto` policy, under which a tool call can pause for approval, and switches off two named tools. It belongs in the `tools:` array of `client.beta.agents.create`.